**I want restricted network access in my Managed Agents cloud environment, but package installs and MCP servers should still be allowed. How is that expressed in Java?**

Use limited networking. In the Anthropic Java SDK, you build a `BetaLimitedNetworkParams` and hand it to the `.networking(...)` method of `BetaCloudConfigParams.builder()`. Two boolean builder options cover your case: `.allowPackageManagers(true)` and `.allowMcpServers(true)`.

```java
import com.anthropic.models.beta.environments.BetaCloudConfigParams;
import com.anthropic.models.beta.environments.BetaLimitedNetworkParams;

var config = BetaCloudConfigParams.builder()
    .networking(BetaLimitedNetworkParams.builder()
        .allowPackageManagers(true)
        .allowMcpServers(true)
        .build())
    .build();
```

Pass `config` to `.config(...)` on `EnvironmentCreateParams.builder()`, then submit the built params with the beta call `client.beta().environments().create(...)`.